# Troubleshooting: "Anthropic could not assume the verify role" in EFS storage setup

Enterprise Frontier Safeguards (EFS, in beta) can keep a workspace's Sealed Safety Data in an Amazon S3 bucket that you own. The Claude Console's **Connect storage** dialog supplies a setup file and a deploy command, and its **Test setup** step checks the result.

**Symptom:** the first failed check begins "Anthropic could not assume the verify role". This entry applies when your IAM roles don't have fixed names such as `anthropic-efs-ingest`, or when the bucket has passed the test before.

**If you changed `RoleDigest` in the CloudFormation command,** open the stack that deployed successfully in the AWS CloudFormation console. Read **Created time** on **Stack info** and `BucketName` on **Outputs**.

| Finding | Action |
| --- | --- |
| Created when you first deployed for this bucket | Delete the stack. Its bucket and KMS key stay behind, so delete that unused bucket too, along with any failed stack that has the name in the dialog's command. Then run the dialog's command with the dialog's file. |
| Older, and shows another bucket | Leave the stack alone and run the dialog's command for this bucket. |
| Older, and shows this bucket | Your deploy altered another bucket's stack. Run nothing more and contact your Anthropic account team at once. |

**If you changed the bucket name in the command,** tell your Anthropic account team.

**If the deployment and command were both correct,** look for an AWS organization policy that blocks Anthropic. One such policy can explain every failed check, and in that case the setup files need no change.

**To retest,** click **Test again**. With the dialog closed, click **Finish setup** in **Storage destinations**, then **Test setup**. Report a test that still fails to your Anthropic account team.